Occasionally a Claude API request clears the API's own access check and is turned away one step later, by the model server. This happens rarely, and the status is 403 Forbidden (`permission_error`), not the 404 that normally reports a model the organization cannot use. The wording of the error identifies the case in logs:

```text
Access to this model requires an access grant your request does not have.
```